Beta is the status of the browser and computer toolsets in Anthropic's Python and TypeScript SDKs on each platform that supports them. The platforms are the Claude API, Amazon Bedrock, Claude Platform on AWS, Microsoft Foundry, Claude Models on Google Cloud (Anthropic managed), and Claude Models on Google Cloud (Google managed). These toolsets let an agent work in a web browser or on a desktop.